`claude_file_viewed` records a load, in the same way as `claude_chat_viewed` and `claude_project_viewed`. The Claude Compliance API Activity Feed writes one of these `claude_*_viewed` activities whenever a Claude app fetches the file, chat or project from Anthropic's servers. Loads of the same item are not deduplicated, so each repeat adds another activity. What the activity establishes is that an app loaded the content. It does not establish that a person viewed it.